**Using a different model than my team in one repo**

*Our committed Claude Code config pins Sonnet. I want Opus for myself in this project, and I'd rather not touch the shared file. Possible?*

Yes. Save your choice in `.claude/settings.local.json` inside the project. Claude Code applies that personal file over the committed `.claude/settings.json`, so your value wins for you alone and no commit is needed.

Suppose the team's committed `.claude/settings.json` contains this:

```json
{
  "model": "claude-sonnet-5"
}
```

Add this to your `.claude/settings.local.json`:

```json
{
  "model": "claude-opus-5-5"
}
```

Your sessions in that project now use `claude-opus-5-5`, while your teammates' sessions continue with `claude-sonnet-5`. The local file is the place for personal overrides that cover you in one project only.